**How to build r3_verify.md in a math-proof siege run**

DIR/r3_verify.md is the query that asks a worker sub-agent to check the draft proof at the end of a `/math-proof:siege` run, DIR being the run directory. The math-proof plugin's siege skill has the orchestrating session build it in two cases. One is a select step after which the file does not exist. The other is the SHORT proof tail, which consists of a draft, no refine, no select, a commit wave of r3_verify.md alone, and finalize; there the session writes no r3_q files either.

Use the shell and retype nothing. Concatenate these parts in order.

1. The fixed instruction:

```
The document below is a draft proof. Check the argument step by
step: for every inequality, interchange, cited result, and 'it follows that', ask whether it actually follows
as written. List every error or gap in order of severity, and say explicitly whether the main claim is
proved.
```

2. A blank line.
3. The line `## The draft proof`.
4. A blank line.
5. The file DIR/proof.md.

Then run the file in the commit wave. In a SHORT tail it is the wave's only query, so the outcome depends on one answer file, DIR/r3_verify.answer.md. The wave gets one re-run. If the answer file is still missing after that, leave the SHORT path, note "tail: short, then full — no verify answer", and carry on as a FULL tail starting at the select step, followed by the commit wave and finalize. Draft and refine come before select in the sequence, so the switch does not include them.